The control `oauth_conditional_access` shows how a placeholder, a stand-in for a missing activity, works over two runs of the Compliance API's daily Security posture check. On run 1, the first for the organization, nothing is stored and the endpoint returns an `attestation` with `state` `review_due`. That is decision-table row 10, Look into, and the placeholder is stored at once with no review. On run 2 the response is unchanged and is compared with the placeholder. The result is row 5, Expected, and you act once on `review_due`.